Someone developing a skill needs to see what came out of the test runs and check the numbers, since the skill is rewritten from their evaluation. In the `skill-creator` skill, part of the skill-creator plugin in Anthropic's anthropics/claude-plugins-official repository, Claude is told to present both the run results and the quantitative metrics to the user by means of one script, `eval-viewer/generate_review.py`.